Thirty minutes is too short an expiry for a Claude Files API file, and 120 days is too long. The permitted window runs from 1 hour (3,600 seconds) to 90 days (7,776,000 seconds), measured from the time of the upload. A PHP developer states the chosen duration as a whole number of seconds in the `expiresInSeconds` argument of `$client->files->upload()`, available without a beta header in Anthropic PHP SDK 0.43.0 or later. The shortest allowed setting looks like this:

```php
use Anthropic\Core\FileParam;

$file = $client->files->upload(
    file: FileParam::fromString($content, 'name.txt', contentType: 'text/plain'),
    expiresInSeconds: 3600,
);
```